A controller at a mid-sized distributor keeps the company's books in NetSuite and is tired of exporting spreadsheets that go stale before anyone reads them. She wants senior-level analysis run against the numbers as they currently stand in the system.

The Claude plugin marketplace on claude.com lists a plug-in built for this, NetSuite Finance Analyst. According to its listing, it delivers Director-level finance analysis on live NetSuite data, which fits her need because it works on the current records.

There is one prerequisite she has to settle first. The plug-in requires the NetSuite AI Connector Service, so she needs that service in place before NetSuite Finance Analyst can be used.